"Which of these two is supposed to be the main one?" asks a ceramics teacher who is building a class introduction. She has a pale pink and a reddish brown in front of her and is unsure which should lead and which should appear as a highlight. Both come from Desert Rose, a theme in the theme-factory skill of Anthropic's anthropics/skills repository on GitHub.

The theme file, `skills/theme-factory/themes/desert-rose.md`, assigns each color a role. Dusty Rose, with the hex color code `#d4a5a5`, is the "Soft primary color." Clay, with the code `#b87d6d`, is the "Earthy accent." So the pale pink is the main color, and the reddish brown supports it. Following those roles, the teacher treats `#d4a5a5` as the leading color of her slides and keeps `#b87d6d` for accents.